# Inference geography in Claude Managed Agents

Inference geography is the region from which an agent's model requests are served. Three settings govern it: the workspace's `default_inference_geo`, the workspace's allowlist `allowed_inference_geos`, and an optional `inference_geo` on the agent's model.

An agent without `inference_geo` has no fixed geography. Each of its requests takes whatever `default_inference_geo` holds at the moment it is served. One consequence is easy to miss: an administrator who edits the default changes the geography of sessions already in progress, and not just of new ones.

Where compliance requires a particular geography, the setting belongs on the agent itself. In the Python SDK (`client.beta`), `model` becomes an object with an `id` and the pin:

```python
from anthropic import Anthropic
client = Anthropic()

agent = client.beta.agents.create(
    name="residency-pinned agent",
    model={"id": "claude-sonnet-5-5", "inference_geo": "us"},
    system="You navigate GitHub repositories. Be terse.",
)
```

Two values are accepted, `"global"` and `"us"`, and the chosen one must fall within `allowed_inference_geos`.

The pin is checked at three moments: when the agent is saved, when a session is created, and on every turn. Suppose the allowlist is later narrowed to exclude the pinned value. New sessions from that agent are blocked, and a session that was already running has its next turn refused. Nothing is grandfathered, and this strictness is the reason the pin can serve as a residency control.

A single session can differ from its agent. Using `agent_with_overrides` on `sessions.create` places that one session in another geography, provided it is allowed, and leaves the shared agent definition unedited.